`ReviewCreatesSummariesAndNotices` carries one condition that `ReviewWritesCasesNamingTheKey` lacks. Both are `s3:PutObject` grants on the review role of a customer-held S3 bucket for Enterprise Frontier Safeguards (EFS) on Claude Platform. Each demands `aws:kms` encryption with the stack's key ARN, and each excludes sessions with source identity (job label) `anthropic-efs-review-removal`. The statement covering `review-summaries/*` and `review-notices/*` adds the `If-None-Match` requirement below, while writes under `review-cases/*` have no such condition.

```yaml
"Null":
  s3:if-none-match: "false"
```